**Q: My agent has a big pile of tools and long instructions. Does Claude have to read all of it on every request?**

No, both can be deferred. Tool search on the Claude API keeps deferred tool definitions out of the model's context until the model loads the ones it needs. Skills provide the same deferral for instructions, so guidance stays out of context until it is called for.

The latency motive is that each uncached input token adds to time to first token on every call that sends it. Deferral can add a call or add tokens elsewhere, though, and the model may use turns fetching what it used to read inline. Compare both setups on your eval, and make the switch between conversations, because it edits `system` or `tools`.